**Pairing session: building an editor form for Managed Agents agents**

Two engineers were sketching an internal web form that lets teammates edit agents in Claude Managed Agents through `POST /v1/agents/{id}`.

**Noor:** Two people could have the same agent open. What stops one from overwriting the other?

**Felix:** The form remembers the `version` it loaded and sends it with the save. For interactive callers that is the recommended default. The number has to be >= 1, and if it no longer matches the agent's current version, the API answers 409.

```json
{"version": 12, "system": "Summarize each pull request in five lines."}
```

**Noor:** Suppose both typed the same text. Does the second save pass?

**Felix:** It still gets a 409. A mismatched `version` fails even when the submitted fields equal the stored ones. The form should re-read the agent and retry.

**Noor:** That body has no `name` or `model`.

**Felix:** Omitted fields are preserved. The scalars, meaning `model`, `system`, `name` and `description`, are replaced only when we send them. A "clear" button makes sense for `system` and `description`, which accept `null`. The other two cannot be cleared, so they get no such button.

**Noor:** Should there be a screen for fixing a typo in version 10?

**Felix:** No, past versions cannot be edited. The history only grows.

**Noor:** Someone asked to turn the pull request summarizer into an onboarding guide.

**Felix:** That is a different purpose, so they should create a new agent with `POST /v1/agents`. Updates are for the same agent with adjusted behavior, like a better prompt or one more tool. The test is whether you would give it the same `name`. If so, update.